A video editing company gave Claude access from Slack to everything in its labs organization on GitHub using one wildcard line. Now a single experimental repository should be excluded, but it has no line of its own to delete.

The wildcard is an `owner/*` entry, such as `acme-labs/*`, in a Claude Tag Bundle, which gives Claude GitHub repository access wherever it is attached in Slack. To remove one covered repository through the Claude Tag API (beta, Claude Enterprise organizations only), replace that entry with the repositories to keep, each listed by name.

This change has two consequences. The list stops covering repositories that Claude's GitHub App reaches later, so future labs repositories need their own entries. The replacement also counts as adding the kept repositories, which organizations with restricted changes can't do. Those organizations include ones that store data outside the US.